**The `ce-claude-code-managed-settings-2026-10-06` beta header**

`anthropic-beta: ce-claude-code-managed-settings-2026-10-06` is the header that every request to the Claude Code Managed Settings API must carry. This part of the Claude API is in beta and is open to Claude Enterprise organizations only. Leaving the header out produces a `404`, and so does calling from an organization that is not enabled for the beta.

```bash
curl https://api.anthropic.com/v1/organizations/claude_code/managed_settings/configuration \
    -H 'Content-Type: application/json' \
    -H 'anthropic-version: 2026-10-21' \
    -H 'anthropic-beta: ce-claude-code-managed-settings-2026-10-06' \
    -H "Authorization: Bearer $ANTHROPIC_API_KEY" \
    -d '{}'
```